**The smart-explore skill**

`smart-explore` is a skill in Cowork Memory, a Claude marketplace plugin that provides persistent memory across Cowork sessions. It explores a project or codebase and uses memory as a guide for that exploration. The skill is meant for requests such as "explore this project", "understand the codebase", "give me an overview" or "catch me up on this project".